**Q: I'm on call a lot. Could Claude in Slack check our dashboards every so often and start digging when an alert fires, or is it only good for answering questions?**

Claude Tag handles both jobs. Watching monitors and alerts is one of its common uses: it runs dashboard checks on a schedule, and it investigates alerts as they come in. The prerequisite is a monitoring connection, such as Datadog, Sentry, or PagerDuty. A connection is an external service an admin has connected for the channel, and Claude Tag begins with no access of its own to your systems, so that has to be in place first. You'll need a Team or Enterprise plan.